**Plugin marketplace (Claude Code)**

A plugin marketplace is a catalog that Claude Code installs plugins from. You add one from a git repository, a URL, or a local path. Inside a running Claude Code session, the command is:

```text
/plugin marketplace add <source>
```

At a shell prompt, the equivalent goes through the `claude` binary:

```shell
claude plugin marketplace add <source>
```

To confirm that the add succeeded, run `/plugin marketplace list` in a session and look for the new marketplace in the output.